Midway through diligence, a deal lawyer decides that the dollar cutoff for what counts as a significant contract is too low. She wonders whether raising it will also rewrite the issues already logged.

It will not, according to an example in the `/corporate-legal:customize` skill of the corporate-legal plugin (Anthropic's claude-for-legal repository). The example illustrates a materiality threshold moving from $250K to $500K, and Claude's explanation reads: "`/diligence-issue-extraction` and `/material-contract-schedule` will now treat $500K as the cutoff. Existing findings stay as logged; re-run if you want the new threshold applied retroactively." The two skills use the new figure from then on, while earlier findings keep their original form. If she wants past work measured against the higher cutoff, she has to re-run those skills after making the change.